`ANTHROPIC_ENVIRONMENT_KEY` plays no part in worker authentication once Claude Managed Agents (beta) is used through a cloud platform. This environment service key normally authorizes a self-hosted worker to poll its environment's work queue and submit results back to sessions. On a cloud platform, for example Claude Platform on AWS or Claude Models on Google Cloud (Anthropic managed), the worker authenticates with the platform's own credentials. Run tool calls where those credentials and the cloud metadata server are out of their reach.